**Hardening a tunnel, rotating credentials, responding to a breach**

An operator who has deployed an MCP tunnel with the Anthropic Helm chart may need to harden the installation, rotate its credentials, or respond to a breach. Those three concerns are what Anthropic's Security guide for MCP tunnels addresses. The tunnel in question is the Claude Platform feature, currently a research preview, that makes upstream Model Context Protocol servers usable from Managed Agents and the Messages API. Diagnosing connectivity, TLS or routing failures belongs to a different guide, Troubleshooting.